**Java SDK: `pathPrefixes` is `Optional.empty()` on several Claude Tag credentials. Am I deserializing something wrong, or is there another endpoint with the paths?**

Your parsing is probably fine; check `readOnly` on those credentials. The Claude Tag API (beta, Claude Enterprise organizations only) doesn't reveal the paths of a read-only Bundle credential, meaning one that the API can read but can't update or delete. For each of them the JSON field `path_prefixes` is `null`, which Java represents as `Optional.empty()`.

Other SDKs show the same missing value differently: `None` in Python and Rust, and `nil` in Ruby and Go. The field is `pathPrefixes` in PHP and `PathPrefixes` in C# and Go. Don't read the empty value as "matches every path." Open the credential in claude.ai to see the paths it really matches.